**Q: My understanding is that the FDA protocol template in the anthropics/healthcare clinical-trial-protocol skill lets me leave the choice of covariates for a secondary endpoint to the SAP. Correct?**

A: Yes, provided the protocol says so. Section 9.4.3 reads: "If decision to specify covariates is deferred for the SAP, indicate here." The SAP is the statistical analysis plan. For each secondary endpoint, 9.4.3 asks you to describe the statistical procedure, with multiple regression, repeated measures mixed models, logistic regression and Analysis of Covariance (ANCOVA) as examples. It also asks for the covariates and factors in the model, your rationale for the covariates, and how they will be selected to achieve a parsimonious model.